**`apiKey`, `authToken`, `credentials`: the PHP SDK v1 rules**

`apiKey`, `authToken`, and `credentials` are the three credential arguments of `Anthropic\Client` in Anthropic PHP SDK v1 (Claude API version `2026-10-21`). Give more than one and the constructor throws `\InvalidArgumentException`. Give one and it is sent alone, with nothing read from the environment or a profile on disk. Only `null` means "not passed", so `new Client(apiKey: '')` sends no credential.

```php
// Throws in v1
$client = new Client(apiKey: $key, authToken: $token);

// Sends only the token, even with ANTHROPIC_API_KEY set
$client = new Client(authToken: $token);
```